**Q: I'm about to switch on Claude in Chrome for the company. Is it one switch, and is there anything I should read first?**

Yes to both. On Team and Enterprise plans, the **Enable for your team** toggle in Organization settings > Claude in Chrome enables or disables the browser extension for your entire organization. Before you turn it on, review the Claude Help Center article "Use Claude in Chrome safely." The extension lets Claude read, click and navigate websites for your users, and browser-based AI carries risks. The article covers those risks, including the prompt injection classifiers, the safeguards in place and the risks that remain, so you can make the decision knowing what is and isn't covered.